A busy litigator finds her drafts cluttered with bracketed tags and headers. She asks whether the litigation-legal plugin from Anthropic's claude-for-legal repository can be set to drop them.

The `/litigation-legal:customize` skill treats several of these as load-bearing guardrails and instructs "do not remove":

- the FRE 408 / privilege gate on `/demand-draft`
- the privilege header on matter outputs
- source attribution tags
- `[verify]` tags on cited authorities

It also names the `[review]` flag and the "do not file without attorney review" framing as load-bearing. A request that would weaken these is guardrail degradation, which the skill tells Claude to flag.

The plugin's README gives the background: every output is a draft for attorney review, and citations are tagged by source to show which need checking. She can still adjust house style, such as brief style or declaration format.